**Q: I just started using Claude Code and people keep warning me about "running out of context." What does that mean?**

In Claude Code, context is Claude's working memory: the material it has in mind while it works with you. The context window is the amount of space Claude can hold in that memory, and the space is finite. Your messages, the files Claude reads and the commands it runs all occupy part of it.

Because there is only so much room, how you use it matters. Claude Code gives you tools for managing it. `/context` shows what is taking up space, `/compact` summarizes the conversation so far to free room (and can lose details), and `/clear` removes everything so you can start fresh.